# Worked example: cloud sign-ins across Linux and Windows SSH hosts

An administrator of Claude Desktop on third-party (3P) allows two hosts for SSH remote sessions, in which Claude Code runs on the host: a Linux build box and a Windows workstation. Devices run Claude Desktop 20.12914.0. Four teams use four providers.

**Amazon Bedrock, in-app AWS sign-in (IAM Identity Center).** The Linux box works once the user has signed in on that host. Windows refuses it, and refuses a named profile too. A bearer token, identity provider sign-in or credential helper avoids that restriction.

**Claude Platform on AWS, AWS profile.** The result is the same, and the alternatives are an API key or a credential helper. For either AWS provider, a named profile is also refused if `inferenceBedrockAwsDir` isn't below the user's home directory, or if the folder is `~/.aws` and `inferenceBedrockProfile` is missing.

**Google Cloud's Agent Platform, gcloud sign-in.** Linux works with a sign-in on the host. On Windows, gcloud sign-in, in-app Google sign-in and a credentials file are all refused, which leaves in-app Workforce Identity sign-in or a credential helper.

**Claude Models on Google Cloud (Anthropic managed), in-app Google sign-in.** With **Google OAuth scopes** empty or no wider than the default, no host sign-in is needed. Wider scopes, a credentials file or gcloud sign-in would need the Linux box (or a macOS host) with a host sign-in.

Either Google team that switches to a credentials file must keep it below the user's home directory on the device.

On a device older than 20.12914.0, all four configurations stop working: an Amazon Bedrock named profile is the only host sign-in that works there, and in-app Google sign-in is refused.